# Go for Java developers: the same Claude request on a Bedrock global endpoint

A developer who knows Anthropic's Java SDK can read the Go SDK by matching two steps. Both examples call Claude Opus 4.6 on Amazon Bedrock's `bedrock-runtime` endpoint.

**Step 1: build the client.** Java sets a backend, using `BedrockBackend` from `com.anthropic.bedrock.backends`:

```java
AnthropicClient client = AnthropicOkHttpClient.builder()
    .backend(BedrockBackend.fromEnv())
    .build();
```

Go passes an option to `anthropic.NewClient`. It imports `context`, `github.com/anthropics/anthropic-sdk-go` and `github.com/anthropics/anthropic-sdk-go/bedrock`:

```go
client := anthropic.NewClient(
	bedrock.WithLoadDefaultConfig(context.Background()),
)
```

Neither snippet contains keys, because each draws on the default AWS credential provider chain.

**Step 2: send the message.** Java chains calls on a builder:

```java
var message = client.messages().create(
    MessageCreateParams.builder()
        .model("global.anthropic.claude-opus-4-6-v1")
        .maxTokens(256)
        .addUserMessage("Hello, world")
        .build());
```

Go fills in a struct:

```go
message, err := client.Messages.New(context.Background(), anthropic.MessageNewParams{
	Model:     "global.anthropic.claude-opus-4-6-v1",
	MaxTokens: 256,
	Messages: []anthropic.MessageParam{
		anthropic.NewUserMessage(anthropic.NewTextBlock("Hello, world")),
	},
})
```

**What stays constant.** The model string is identical in the two languages, and its `global.` prefix selects the global endpoint, which routes requests dynamically for maximum availability. The limits also come from the model and platform. Claude Opus 4.6 falls among the Claude 4.6 and later models with a 1M-token context window on `bedrock-runtime`, while Claude Opus 4.5, Claude Opus 4.1, Claude Sonnet 4.5 and Claude Haiku 4.5 have 200k tokens.

**A shared hazard.** The latest SDK version defaults to API version `2026-10-21`. Bedrock requests that send it to a model numbered 4.6 or lower can return a 400 error. In either language, stay on an SDK version from before that default and pin it where it is installed.